On December 11, 2026, Anthropic announced that a spoken request in Claude's voice mode could set Claude to work on a document, presentation or spreadsheet while the user keeps talking. The capability was released as a beta. The announcement appeared in the Claude changelog on claude.com under the title "Give Claude tasks in voice mode."